**I run platform engineering at the parent level, and five business units sit under us as child organizations. How many credentials and how many jobs should I plan for to check their Access Transparency logs?**

Plan for one credential and five verifications, assuming all five children are enrolled. A single parent-organization key can read the Access Transparency transparency log (beta) of any enrolled child organization through the Compliance API. Each request picks the child's log with the `organization_id` parameter.

The job count follows the number of logs. Every child has its own log, its own origin string, and its own saved checkpoint, the signed statement your verifier keeps so that it can later prove the log only grew. Each of the five therefore needs a separate verification that keeps its own state.